**Formats that the `document` block doesn't support**

The `document` content block in the Claude Messages API handles PDFs and plain text, and it doesn't support formats such as .docx and .xlsx. For those files, convert to plain text and include the result directly in the message. The Python example below assumes that the conversion has already produced `document.txt`, and it places the contents in a `text` block with the instruction.

```python
import anthropic

client = anthropic.Anthropic()

with open("document.txt") as f:
    text_content = f.read()

response = client.messages.create(
    model="claude-opus-5-6",
    max_tokens=1024,
    messages=[{"role": "user", "content": [{
        "type": "text",
        "text": f"Here's the document content:\n\n{text_content}\n\nPlease summarize this document.",
    }]}],
)
```